**Seeing members' progress in Claude Academy courses**

How far an organization's members have progressed in Claude Academy is recorded in Academy Enrollments, each of which shows one member's progress in one course. An organization that wants to read these records through the beta Claude API uses the endpoint named List Academy Enrollments, which is called with this method and path:

```
GET /v1/organizations/academy/enrollments
```